# Worked example: blocking Purview-labeled content in the Microsoft 365 connector

An administrator of Claude Desktop on 3P (third-party) wants the bundled Microsoft 365 connector to refuse content that carries a particular Purview sensitivity label. The label has two sublabels. The setting lives in the `sensitivityLabels` array of the `managedMcpServers` entry whose `server` is `microsoft365`, and it covers Outlook email plus Word, Excel, PowerPoint, PDF and MP4 files in OneDrive and SharePoint.

First, every device is updated, since an older version blocks only files, or nothing. Then the entry is written:

```json
{
  "name": "m365",
  "server": "microsoft365",
  "tenantId": "<tenant-guid>",
  "clientId": "<oauth-client-id>",
  "sensitivityLabels": [
    { "labelId": "<parent-label-guid>", "effect": "block" },
    { "labelId": "<first-sublabel-guid>", "effect": "block" },
    { "labelId": "<second-sublabel-guid>", "effect": "block" }
  ]
}
```

Three items are listed because the parent does not cover its sublabels. Each `labelId` holds a GUID rather than the label's name, and `effect` can only be "block", which makes the connector refuse to read or change the item. `tenantId` has to be the tenant's GUID, and any other Microsoft 365 entry that can reach the tenant gets the same GUID and list or is removed.

With this in place, files are checked by extension, and an email and its attachments by the email's label. Word, Excel, PowerPoint and PDF attachments are also checked by their own label, apart from .doc, .xls and .ppt. OneNote, Loop and Whiteboard items are refused. Unchecked content includes new files, new email, calendar events, Teams messages, site pages, meeting transcripts, and files inside a folder that is moved, copied or deleted. Until Microsoft indexes a label, search can still show a blocked file's name or an email's headers.